**Confused: one colleague says web fetch ignores the system prompt, another says it trusts it. Who's right?**

Both, because Claude's web fetch tool runs two separate checks. The first asks where the URL appeared, and a URL found only in the system prompt fails it. The second applies when a URL seems to contain a credential, such as an API key or a password. Here the system prompt does count: the credential is treated as provided if it appears there or in the text of a user message. A credential that shows up only in a tool result isn't accepted, and the fetch is refused with `url_not_allowed`. To fetch such a URL, include the URL in a user message.